Contentful MCP is a plugin listed in the Claude marketplace, at claude.com/marketplace/plugins/contentful-mcp. Its tagline is "Manage your content from Claude." The listing page carries an "Add to Claude" button and describes the Contentful Remote MCP App, the app that makes Contentful spaces accessible to AI agents so that they can perform content management operations.